The meeting password field in Zoom's web Client View is written in camelCase with a capital W:

```javascript
passWord: '',  // Note: camelCase with capital W
```

Alongside it go `sdkKey`, a `signature` produced on the server, `meetingNumber`, `userName`, and the `success` and `error` callbacks. Together these make up the object passed to `ZoomMtg.join()` in the Zoom Meeting SDK, as the `build-zoom-meeting-sdk-app` skill of the Zoom plugin in Anthropic's knowledge-work-plugins repository demonstrates.